One manual task falls to an organization owner after the move to the latest version of Claude Security: going to the Webhooks page and recreating certain webhooks. The task exists because the migration from the retired earlier version left one category uncopied. Anthropic's November 23, 2026 Claude changelog entry identifies that category as organization-wide webhooks.